**Q: `ant` printed a note on stderr about an environment variable overriding my profile. I thought a browser login always took priority?**

It's the other way around, and this is the number one auth trap in the `ant` CLI for the Claude API. An `ANTHROPIC_API_KEY` or `ANTHROPIC_AUTH_TOKEN` still exported in your shell outranks every profile saved by `ant auth login`, even when the value is stale. The stderr note is `ant` telling you so, and `ant auth status` shows which source won.

One exception exists from `ant` 2.17.0: a profile passed with the `--profile` flag is not overridden.

```sh
ant --profile <name> models list
```

In all other cases, unset the variable to use the profile. Setting it to an empty string doesn't work.